**Which shell and web actions prompt in Claude Code**

A shell command waits for approval unless it is one of Claude Code's built-in read-only commands. A fetch with WebFetch waits too, except for built-in preapproved documentation domains, and a search with WebSearch also needs your yes. This set of prompts belongs to Manual mode. The pattern differs in the other permission modes. If a classifier is reviewing actions in your place, the session is in auto mode.